The tax-season-organizer skill is part of Anthropic's Small Business plugin, kept in the anthropics/knowledge-work-plugins GitHub repository. Its reference file `output-formats.md` sets the document structure for two paths. Path 1 produces a quarterly estimated tax summary, and Path 2 produces a 1099 prep package. For either document, the skill puts the not-tax-advice line in the header itself, so the disclaimer appears at the top of the document and not just in the chat.